Hiro administers developer workstations at a robotics company. His Macs carry an MDM profile with Claude Code settings, and he wants them to follow the company's central configuration. One of the values has no equivalent there.

A computer with Claude Code managed settings (a `managed-settings.json` file, an MDM profile on macOS, or a registry policy on Windows) ignores the Enterprise Admin Console of a Claude Desktop third-party (3P) organization. Hiro has two ways to change that.

The first is removal. He moves the settings into the console, then removes all of them from the computer, and deploys no Claude Code settings there afterward.

The second is to keep the managed settings and name his organization in them. This fits when a needed setting can't be set in the console, as in Hiro's case, or when he wants to require the sign-in. A file that requires the sign-in also stops Claude Desktop from working on that computer.